**Am I right that krea-generate is meant to come before a generation, to help pick a model and write the prompt?**

Yes. In the Krea plugin from the Claude marketplace, the krea-generate skill provides model recommendations and prompting guides, and its description places it ahead of the generation step. The wording is: "Use before any image, video, edit, or enhancement generation (beyond the simplest one-shot request) for model recommendations and prompting guides." Four kinds of generation are covered there: images, videos, edits and enhancements. The parenthesis sets the exception, so the simplest one-shot request does not call for krea-generate, while anything beyond that does.